**Is it safe to call the List Bundles output our complete Bundle inventory in a Claude Tag access review? Every request succeeded and I read all the pages.**

Don't call it complete. The Claude Tag API (in beta, and only for Claude Enterprise organizations) leaves out Bundles that Claude Tag manages. A Bundle is a named set of access such as connectors and repositories, and one that Claude Tag creates for a channel is an example of the managed kind. Successful requests and full pagination get you everything that the API lists, which is still less than your organization's full set.

The gap carries into the next step of an audit. If you take Bundle IDs from List Bundles and list each one's targets, the managed Bundles never enter the loop. State that exclusion in the review.